# Case study: an operator override for a research agent on Claude Fable 5.2

A team runs long research sessions on Claude Fable 5.2 with prompt caching, compaction at a token threshold, and earlier thinking blocks sent back on each request. Operators want to inject new instructions into a live session. The team weighs three implementations.

**Option 1: rewrite the system prompt immediately.** Even if accepted, this is costly. The affected prefix is billed as a write at 1.25x the input price for the 5-minute cache. Claude Fable 5.2 reads at 0.025x, as do Claude Mythos 5.2, Claude Fable 5.1 and Claude Mythos 5.1, which makes the write 50 times a read at list prices. Acceptance is not assured either: models that run the prefix check can answer a system prompt or `tools` edit with a 400 error.

**Option 2: rewrite it right after a compaction.** The break does not lift the check. In Anthropic's test on Claude Fable 5.2 and Claude Opus 5.5, requests that edited the system prompt or `tools` and returned earlier thinking blocks drew the 400 error even as the first request after a threshold compaction.

**Option 3: send a mid-conversation system message.** The instruction travels in `messages` and the cache is kept. Anthropic compared both forms on the Messages API with Claude Fable 5.1, Claude Opus 5.5 and Claude Sonnet 5.5, using about 100,000 cached tokens that included the first reply and its thinking. The message form cost up to $0.026 USD, and the edit up to $1.26 USD. A top-level effort change reached $1.02 USD.

**Outcome.** The team picks option 3, subject to confirming that its model and platform support the form. Future effort or tool overrides would use per-message effort and the add, remove, or turn off tools feature, both in beta, after the same check.